The built-in browser in Cowork (`builtinBrowserEnabled`) began hiding certain fields from Claude in Claude Desktop v6.28899.2 (2026-11-19), for third-party (3P) deployments. Recognized password, one-time code, card and Social Security number fields appeared as grey boxes in screenshots and were left out of page text. The protection is incomplete: it can miss fields, and screenshots still show numbers that a page prints.